**Why does my `iss` check fail on the Sign in with Claude callback?**

*The redirect comes from auth.claude.com, so I compare `iss` with `https://auth.claude.com`. Every login gets rejected. What am I missing?*

You are expecting the wrong value. The `iss` query parameter identifies the issuer of the sign-in, and that differs from the host that performs the redirect. In the Sign in with Claude beta, the URL-decoded value must be exactly `https://identity.anthropic.com/users`.

In the raw URL it appears encoded, as `iss=https%3A%2F%2Fidentity.anthropic.com%2Fusers`, so compare after decoding. In Python, with `params` holding the decoded query parameters of the callback:

```python
if params.get("iss") != "https://identity.anthropic.com/users":
    raise ValueError("iss does not match")  # redirect to your error page
```

A missing `iss` fails this check just as a wrong one does. In both cases, stop and redirect to an error page.